The Claude 4 System Card is a single document from Anthropic that gives detailed documentation of the Claude 4 models. It is published at https://www.anthropic.com/claude-4-system-card. Its title and URL name only the generation, Claude 4, and the Model cards page of the Claude Platform documentation links to it as one entry for those models.